# A Day of Small Requests: Cards, Files and Memory in Claude

Not every request to Claude, Anthropic's AI assistant, is a large project. One user's ordinary day shows three features that handle small ones.

In the morning Tomás asks about the weather and gets a **card**, one of Claude's ready-made answers for everyday asks. Later he looks for places near a client's office, and those appear on a map card. When he needs to confirm a meeting, Claude offers a draft that he can send from his email. Apps he has connected can contribute their own cards as well.

After lunch the client asks for a PDF summary. Here the format is the requirement, so Claude creates a **file**. Tomás has three ways to take it: download it, open it in Google Drive, or open it in the app that owns the format. The same applies to a spreadsheet meant for Excel or a deck meant for PowerPoint.

By now Tomás rarely explains his team or current projects, because he turned on **Memory** in Settings after finding that it wasn't yet on. Memory is what Claude retains about a person across conversations, including their team, their projects and how they like to work. It has filled in as he used Claude. A colleague recently moved to another group, so he opens Memory, reads the entry and edits it, which he can do at any time.

In the evening he asks for a recipe. It arrives as a card with a cooking mode that goes step by step.